**Telling a rename from a text edit**

Whether a Claude Security knowledge document had its text rewritten or was renamed can be read from the Claude Compliance API activity feed (`GET /v1/compliance/activities`). On a `claude_security_knowledge_document_updated` event, the value "content" marks a change to the text and "name" marks a change to the name. These values appear in the optional `updated_fields` array. A missing or empty array does not mean that the document stayed the same, since it occurs on events that did not record which parts were changed.